**Keeping hold of Zoom breakout room interfaces as roles arrive**

So that other code can reach a breakout room role's interface, the Zoom plugin's example for the Zoom Windows Meeting SDK (in Anthropic's knowledge-work-plugins repository) saves each pointer in a member variable and returns it from accessors:

```cpp
IBOCreator* GetCreator() { return m_boCreator; }
IBOAdmin* GetAdmin() { return m_boAdmin; }
IBOAttendee* GetAttendee() { return m_boAttendee; }
IBOData* GetData() { return m_boData; }
IBOAssistant* GetAssistant() { return m_boAssistant; }
```

Those pointers arrive, in the same order, as the arguments of `onHasCreatorRightsNotification`, `onHasAdminRightsNotification`, `onHasAttendeeRightsNotification`, `onHasDataHelperRightsNotification` and `onHasAssistantRightsNotification`, all callbacks of `IMeetingBOControllerEvent`.